**Q: My agent is meant to run on a schedule, but I believe launch-your-agent sets up the schedule last. True?**

True. Even for scheduled work, the launch-your-agent skill first runs everything as ad-hoc Claude Managed Agents sessions. It creates the scheduled deployment last, once a session has passed the rubric, the list of criteria that defines a good result. Your timing is still captured during the interview: the cron line and the timezone are recorded verbatim in the build sheet, the output of the interview that determines the configuration. Claude warns about the 1–3am DST (daylight saving time) window only if you pick a time inside it, so a 7am schedule draws no such warning.